The save went through without complaint, so a developer at a camping-gear rental shop assumes that the booking assistant's old Amazon S3 bucket is back in service. Its IAM roles, however, were deleted earlier. With customer-owned storage in Enterprise Frontier Safeguards (EFS, in beta), a clean save is not evidence of write access in two setups: on Claude Platform on AWS, and wherever the roles have fixed names. In those setups, Anthropic doesn't check a **Draining** bucket (one that a workspace used before but none uses now) ahead of the save. The save can succeed although Anthropic can't write to the bucket.

The rule is to leave a bucket unselected from the time its roles are removed until they are back. With Terraform, a later apply creates them again. With CloudFormation, redeploying the template doesn't restore Anthropic's access, so contact the Anthropic account team before selecting the bucket.